Kwame is a site reliability engineer whose repositories and tools live on his office workstation. At lunch he thinks of a new task, but he has only his phone, and he wants to begin a brand-new Claude Code session on that workstation rather than wait until he is back.

The `claude remote-control` command covers this: it lets you spawn a new local Claude Code session from the mobile app.

```
claude remote-control
```

It differs from the `/remote-control` slash command, which lets you control a local session from your phone or the web.

`claude remote-control` is available on Pro, Max, Ultra, Team, and Enterprise plans on CLI v2.1.51+, so Kwame should check both his plan and his CLI version. Remote control is also off by default and may be disabled by his organization's policy. The mobile app is the Claude app for iOS or Android, under the Code tab.